**Claude apps gateway won't start after upgrade. One `envHelper` path begins with `\??\`. Related?**

That path is a cause of refusal. Claude Code 2.1.281 (September 23, 2026) changed the Claude apps gateway to refuse to start when a `managedMcpServers` entry has an `envHelper` path that starts with `\??\` or with `/??/`. The reason is on the client side: current Claude Desktop refuses to run a path in that form. Go through each entry under `managedMcpServers`, find any `envHelper` value with either prefix (backslash or forward-slash form), and rewrite it so that it starts with neither. This check applies from 2.1.281 on.